**Q: Beta header for MCP tunnels? And does ZDR cover them?**

The beta header value for MCP tunnels on Claude Platform is:

```
mcp-client-2026-11-21
```

As for ZDR (zero data retention): no, the feature is marked as not eligible. MCP tunnels connect a Claude Platform workspace to private Model Context Protocol servers, so that Claude Managed Agents or the Messages API can call them, and they are a research preview on the Claude API. Although tunnel payloads are encrypted while crossing Cloudflare's network, that protection is a separate matter from ZDR eligibility and doesn't make the feature ZDR-eligible.